Two commands are on the screen, and the data engineer building a brewery's internal inventory forecaster isn't the one who administers the company's Azure. He plans to forward both to the subscription owner and go to lunch.

He is granting verification access, the step in Anthropic's Verification Portal that comes before an Azure subscription is verified as a linked cloud account. The two commands call for different roles:

1. The first goes to someone with a Microsoft Entra role such as Cloud Application Administrator.
2. The second is run by a subscription owner.

Because other people administer the cloud here, his message should also contain the directory (tenant) ID, one of the two values he entered in the link form. The commands must be run exactly as the portal shows them, since verification checks for exactly that setup. Once the setup finishes, he clicks **I've granted access**.